**Q: Installing a Claude Code plugin died with `The retry over SSH failed too`. What should I look at?**

Begin with the usual checks for a failed clone: confirm the repository exists and you have access, for example with `git ls-remote <url>`, and confirm git can get your credentials without a prompt or askpass program. This message calls for two more checks:

- Make sure this machine can reach `github.com`.
- Make sure the repository and `ref` in the plugin's marketplace entry, its listing in the catalog, both exist.

If the repository or the `ref` is missing, ask the marketplace's owner to fix the entry, then refresh the catalog before retrying. After the checks, run the install again from your shell:

```shell
claude plugin install <plugin>@<marketplace>
```